Callers can replace `http.DefaultTransport`, so the Anthropic SDK for Go has no control over which concrete type sits behind that interface value. For any value of that kind, hand-written SDK code should assert the type with the `, ok` form:

```go
v, ok := x.(T)
```

Writing the single-value version, `x.(T)`, on such a value is something reviewers report as Important, following the repository's own rules in `REVIEW.md` of anthropics/anthropic-sdk-go.